While making a design or slide deck in Claude, a person can find design systems brought over from standalone Claude Design in the design system menu. For the complete list, and for an Owner who wants to pick the organization's default through a design system's "Set as default" menu option, the place to go is the Artifacts page, labeled Library for some accounts. There, open the Claude Design menu and choose "View design systems."